A data analyst at a media agency is designing a table to record the agency's Claude environments. He has been guessing at column headings and would rather base them on what the lookup for a single environment really sends back.

The Claude API's Get Workspace endpoint (beta), `GET /v1/organizations/workspaces/{workspace_id}`, returns a `BetaWorkspace` object. Its example response has twelve top-level fields:

- `id`
- `archived_at`
- `compartment_id`
- `created_at`
- `data_residency`
- `display_color`
- `external_key_id`
- `name`
- `tags`
- `type`
- `user_profile_id`
- `inference_data_privacy`

Nine of these hold plain strings in the example and map directly to columns. The other three, `data_residency`, `tags` and `inference_data_privacy`, are nested objects, so he needs to flatten them or store them as JSON.